Mechanics at an elevator maintenance firm need quick answers from service bulletins, which the firm already indexes in its own database. The Go developer on the project is unsure who does the looking up: does the firm's index still have a role once Claude is involved?

It does. With the Claude API's `search_result` blocks, the developer supplies the text. The application runs its own retrieval, picks the passages that match the mechanic's question, and passes that text to Claude. In the Anthropic Go SDK, each passage goes in the `Content` field of an `anthropic.SearchResultBlockParam`, along with a `Source`, a `Title` and `Citations: anthropic.CitationsConfigParam{Enabled: anthropic.Bool(true)}`.

In the other direction, the text that Claude cited comes back on the response's text blocks, in the `Citations` field of each `TextBlock`. The firm's app can read it there and display the bulletin wording behind the answer.